An automated optimizer is hunting for a cheaper Claude setup for an event-ticketing chatbot. Its proposals say things like "this should help," and its reports find every outcome unsurprising. The developer has no way of telling whether it understands the system.

Each round's proposal should commit to numbers before anything is measured. For every cell, meaning each configuration to be tested, the optimizer states a point estimate and an 80% interval, and it does so for both score and cost.

Once the round finishes, the outcomes are compared with those intervals. When a result falls outside its interval, the next round's intervals are shifted and widened. Every round thereby corrects the optimizer's own predictions. The developer adds these fields to the proposal template, alongside named falsifiers that state what result would kill the lever under test.